`JsonSchemaLocalValidation`, `JsonField` and `JsonValue` are three JSON-related types that the Claude API Java SDK provides through `com.anthropic.core`. They are separate from the request and response types, which belong to `com.anthropic.models.messages` for non-beta calls and `com.anthropic.models.beta.messages` for beta calls. Importing any of the three uses the `com.anthropic.core` prefix followed directly by the class name.

```java
import com.anthropic.core.JsonField;
import com.anthropic.core.JsonSchemaLocalValidation;
import com.anthropic.core.JsonValue;
```